**Six interface methods of the Zoom Contact Center iOS SDK**

Six methods count as the key interface methods of the Zoom Contact Center iOS SDK, per the iOS reference map in the contact-center skill of the partner-built Zoom plugin for Claude (Anthropic's knowledge-work-plugins repository). Four of the six have names ending in `Service`: `chatService`, `zvaService`, `videoService` and `scheduledCallbackService`. The two that break that pattern are `sharedInstance`, which the map places first, and `getCampaigns`, which it places last.

```
sharedInstance
chatService
zvaService
videoService
scheduledCallbackService
getCampaigns
```